**Code review: one Python helper for Excel and PowerPoint skills**

*Draft behavior:* two near-identical functions called `client.messages.create`, one per file type, and read file metadata without any check. The revision below follows the Claude Cookbook tutorial "Introduction to Claude Skills" (October 14, 2025). `client` is an `Anthropic` client and `OUTPUT_DIR` is the output folder.

```python
from file_utils import (
    download_all_files, extract_file_ids, get_file_info, print_download_summary,
)

def make_document(skill_id, prompt, prefix):
    response = client.beta.messages.create(
        model="claude-sonnet-4-6",
        max_tokens=4096,
        container={"skills": [{"type": "anthropic", "skill_id": skill_id, "version": "latest"}]},
        tools=[{"type": "code_execution_20250825", "name": "code_execution"}],
        messages=[{"role": "user", "content": prompt}],
        betas=["code-execution-2025-08-25", "files-api-2025-04-14", "skills-2025-10-02"],
    )
    file_ids = extract_file_ids(response)
    if file_ids:
        results = download_all_files(
            client, response, output_dir=str(OUTPUT_DIR), prefix=prefix
        )
        print_download_summary(results)
        for file_id in file_ids:
            info = get_file_info(client, file_id)
            if info:
                print(info["filename"], f"{info['size'] / 1024:.1f} KB", info["created_at"])
```

**Comment 1, wrong namespace.** Skills are a beta feature and need `client.beta.messages.create`. The `container` parameter that loads a skill is available only there.

**Comment 2, duplication.** An Excel request and a PowerPoint request share the code execution tool and all three betas. Aside from the prompt, just `skill_id` differs, so pass `"xlsx"` for a workbook or `"pptx"` for a deck.

**Comment 3, helper origin.** The four imported functions live in the cookbook's local `file_utils` module. `extract_file_ids` returns the IDs, `download_all_files` writes each file under a filename prefix, and `print_download_summary` reports the outcome. With the tutorial's output folder, the prefix `"budget_"` gives `outputs/budget_*.xlsx`.

**Comment 4, unchecked metadata.** `get_file_info(client, file_id)` supplies `filename`, `size` and `created_at`. Keep the `if info:` guard ahead of those lookups, and divide `size` by 1024 when showing KB.